A technical writer, Jonas, has about 1,400 reference files that he keeps attaching to chats a few at a time. He wants Claude to be able to read them during every task on his manual.

Claude Code Projects, in public beta, lets him give files and folders to the threads that Claude starts for each task. He adds them in the **Context** field of the **New project** dialog, or later in the project's **Context** tab.

Uploads at claude.ai/code or in the desktop app have limits: up to 1,000 files and 2 GB at a time, and a single file can be up to 480 MB. Jonas's 1,400 files exceed the file count for one upload, so he splits them into two batches. A 600 MB archive in his collection is over the single-file limit.